Two teams can want Claude to drive a graphical interface and still disagree about who should run the environment. One team prefers to operate it themselves, which is the self-hosted, client-side setup. The other leaves hosting to Anthropic, which is the server-side setup. Both are served by the same Anthropic-provided tool on the Claude API, because computer use can be deployed on either side.